**I switched my Claude RAG prompt from prose answers to JSON-only output and changed nothing else. Could that explain the missing citations?**

It could. When a prompt asks for only JSON, a response built on `search_result` blocks might contain few or no citations. That caveat applies to the models that support the feature, `claude-opus-5-6` among them, and it holds even though each block has `"citations": {"enabled": true}`. A `search_result` block is the Claude API content block that supplies your own retrieved text with a source and title, and citations normally appear on the response's text blocks that use that text. The blocks themselves can be perfectly valid while the JSON-only instruction reduces the citations.